**We froze all configuration for two weeks. Will posture output stay identical?**

*Hi! Our admins agreed to change nothing in Claude Enterprise over the holidays. I told my manager that the Security posture results we pull from the Compliance API would therefore match before and after the break. Was I right to promise that?*

You may need to walk it back. The Security posture endpoint evaluates every security control afresh when you call it, and a result can change with no setting changed. Reaching an end date is one such event: if an end date comes during your freeze, the response after the break can differ from the one before it, although the configuration is exactly the same. Anthropic changing a recommended value can do this too. A difference across the freeze therefore doesn't prove that somebody broke it.